An astronomy club's observation planner, written in C#, gives Claude Sonnet 4.6 a set number of tokens to reason with on every request. The maintainer is choosing a newer model and wonders whether that line can stay.

It cannot. The fixed thinking budget in the Anthropic C# SDK, `new ThinkingConfigEnabled { BudgetTokens = N }`, is already deprecated on Sonnet 4.6 and on Opus 4.6. It is removed on Fable and Mythos 5/5.1/5.2, Opus 4.7+ and Sonnet 5+, where a request that sends it is rejected with a 400.

All of these models use adaptive thinking, in which Claude decides when and how much to think. The replacement on `MessageCreateParams` is:

```csharp
Thinking = new ThinkingConfigAdaptive { Display = Display.Summarized },
```

Sonnet 4.6 supports this form too, so the maintainer can change the line first and switch models afterwards.